On Monday morning, a support lead at a ticketing company hears that some customers never saw the weekend's announcement. She has no analyst available, and her director also wants to know how the campaign went overall.

Her company sends through OneSignal, so the OneSignal MCP server in the Claude marketplace is relevant. Its listing says that AI agents using the server can answer product and campaign questions, troubleshoot delivery and engagement issues, and generate insights. The missing announcement is a delivery issue, and the director's request is a campaign question, so both fall within what the listing describes.

These abilities rest on the direct access to OneSignal's customer engagement platform that the listing says the server gives agents. She selects "Add to Claude" on the OneSignal listing, then puts both questions to the agent.